Looking for the ready-made Excel or Word Skill in Anthropic's coding product will turn up nothing, and the PowerPoint and PDF ones are missing too. Those four pre-built document Skills are offered on claude.ai and the Claude API instead. What a developer does get is support for custom Agent Skills, plus the bundled open-source Claude API skill. This is the Skills lineup of Claude Code.